**We run a self-hosted worker. I'm assuming an interrupt kills whatever call is in progress, since the server closes it?**

Don't assume that. In a Claude Managed Agents (beta) session with async tools, where tool calls run while the agent keeps working, the server can close a call, for example at an interrupt. Closing it doesn't stop execution on your side. Client code that is running the call keeps running, and a self-hosted worker can still run the call too.

Once a call is closed, the server ignores any result that you send for it. The sign to watch for is the server's error result. The server writes a `user.custom_tool_result` event when it closes a call, so don't assume that every such event on the stream came from your client.